**Practice problems: which credential bills the customer?**

These problems cover Linked billing, the beta Claude Platform feature in which your customers' own Claude organizations pay for Claude API usage in your product. The operator service account is the non-human account that your back end acts as, and **Offline access** is a switch on the app's **Permissions** tab.

**Problem 1.** A reporting service calls Claude only from its own servers, using the operator's credential and naming each customer's user profile. Should **Offline access** be on?

*Answer:* No. An app that bills solely with the operator's own credential leaves it off.

**Problem 2.** A product launches a sandboxed agent per customer, and the agent calls Claude itself. What does it bill with?

*Answer:* The customer's own OAuth access token, because the developers don't fully control that code. The token can bill that customer and no other. **Offline access** must be on.

**Problem 3.** A team controls all of its code yet wants each billed request to use the customer's token. Does that change the setting?

*Answer:* Yes. That is billing with customers' tokens, so **Offline access** goes on.

**Problem 4.** As which account, and where, does a request with a customer's token run?

*Answer:* It counts as the operator service account and runs in the app's default workspace, inside your organization.

**Problem 5.** An agent's job lasts three hours. What keeps it billing?

*Answer:* The access token expires within 1 hour, so a refresh token must obtain new ones, which needs no action from the customer. With **Offline access** on, request `billing:attribution offline_access` when sending the customer to approve.